# Runbook: reviewing how sessions end on Claude Code self-hosted runners

Use this runbook for runners that execute Claude Code cloud sessions in a self-hosted environment, a public beta on Team and Enterprise plans. It relies on the runner's Prometheus series.

**Compare the three ending counters.** Each carries a `client_platform` label naming the session's origin.

| Counter | What it counts |
| :- | :- |
| `claude_code_self_hosted_runner_sessions_completed_total` | Clean endings, a wider category than a plain clean exit |
| `claude_code_self_hosted_runner_sessions_failed_total` | Endings in failure |
| `claude_code_self_hosted_runner_sessions_interrupted_total` | Terminations by the runner for an operational reason rather than a session outcome |

**Filter Slack traffic with a regex.** The Slack integration that created a session determines whether its label is `claude_in_slack` or `claude-in-slack`. One selector covers both:

```promql
sum(claude_code_self_hosted_runner_sessions_failed_total{client_platform=~"claude[-_]in[-_]slack"})
```

**Look for sessions that have gone idle.** Sort `claude_code_self_hosted_runner_session_idle_seconds{session_id,client_platform}` from highest to lowest. This per-session gauge reports the seconds elapsed since a session went idle, which helps when terminating sessions stuck on a permission prompt that nobody has answered.

**Check release attempts.** Two series need Claude Code v2.1.341 or later. `claude_code_self_hosted_runner_release_calls_total{outcome}` tallies the runner's calls to release a session, and the outcome is `released`, `declined`, or `failed`. For a session waiting at a permission prompt, `claude_code_self_hosted_runner_session_release_refused_seconds{session_id,client_platform}` gives the seconds since the first release call that was declined or failed. It shares the `session_id` label with the idle gauge, so you can look up one session in both.